**At what moment does live traffic start reaching the second Compose project in a Claude Enterprise MCP tunnel rollout?**

It begins when the new tunnel client connects. From then on, a member's call can land on either the old project or the new one. In the no-gap Docker Compose procedure, you start that client only after the new proxy has logged `mcp-proxy listening`, using the `NEW` variable that holds the second project's name:

```bash
docker compose -p "${NEW:?}" up -d && sleep 5 && docker compose -p "$NEW" logs tunnel-client
```

Proceed to testing only when this log shows `relay authenticated` and has no `at capacity` line. Anything else is a failed check: remove the new project with `docker compose -p "${NEW:?}" down`, and undo or correct the edit immediately.